`session.id` is a random identifier in the telemetry that Claude for M365 (the add-in for Excel, PowerPoint, Word, and Outlook) sends to a custom OpenTelemetry collector. The add-in generates it when the task pane loads and replaces it with a new one when the chat is cleared, for example when the user starts a new chat, deletes all chats, or signs out. Opening an earlier chat from the history list keeps the current value, so one `session.id` can cover several chats.